`federation_rule_id` does more than identify a rule in a Workload Identity Federation token exchange on Claude Platform. The rule that it names (`fdrl_...`) determines which service account the minted token acts as, so the caller of `POST /v1/oauth/token` has no separate way to choose the account. The request's `service_account_id` field is optional. A caller can omit it, and a caller that includes it must send the `svac_...` ID of that rule's target service account.